Hover options on a literature map that Claude has drawn inline include copying the map as an image. The map is the diagram of papers clustered by argument, with tension lines between camps that disagree, which Claude produces within a conversation. Moving the pointer over it brings up the copy options. For continued iteration on the map, asking Claude to turn it into an artifact is the alternative.